The Data retention page of the Claude Console, at https://platform.claude.com/data-controls/retention, is where you attach a customer-managed key (CMEK) to a workspace. Select the workspace at the top of the page, pick your key under **Encryption key**, and save. Repeat for each workspace that will use the key. Beforehand, the key must be created in AWS KMS, Google Cloud KMS or Azure Key Vault and registered with Anthropic. Attaching is permanent.